What the memory tool offers a Claude Platform agent is a place to write facts down and retrieve them later. Without it, those facts would be lost when the context window resets. It can be added to any agent that has to remember prior sessions. A support agent can use it to recall a customer's earlier issues, and a project assistant can use it to track decisions that were made last week.